A transformation lead at a retail chain has approval to expand a successful AI pilot and wants to anticipate what will slow the rollout. Anthropic's The 2026 State of AI Agents Report frames her situation as the central one: it says the question facing leaders in 2026 isn't whether to adopt AI agents but how to scale them strategically. The report lists three issues to address along the way, with figures from the late-2025 survey Anthropic ran with Material among over 500 US technical leaders. Integration challenges stood at 46%, data quality requirements at 42%, and change management needs at 39%. Her risk register can start with those three entries, with integration the highest of the three and change management seven points behind it.